The claude-md-improver skill's update guidelines, from Anthropic's CLAUDE.md Management plugin, reject two kinds of low-value lines in a CLAUDE.md file. The first is obvious code information, since a name already conveys it:

```markdown
The `UserService` class handles user operations.
```

The second is generic best practice, rejected as universal advice rather than anything project-specific:

```markdown
Always write tests for new features.
Use meaningful variable names.
```